The tool result shape work of the MCP Core Primitives Working Group covers two things for the Model Context Protocol. The first is explicit result selection and routing that is independent of format. The second is return types that clients can discover before generating code. Both are topics that the group is working on under its charter of 2026-11-11, which set no target date for this item.